# Decision guide: an e2e test of the Claude Agent SDK for Python has failed

The README in the `e2e-tests/` directory of anthropics/claude-agent-sdk-python gives advice for three kinds of failure in the end-to-end (e2e) tests. Start from the symptom.

**Does the output say "ANTHROPIC_API_KEY environment variable is required"?**

Then the environment variable holding the Anthropic API key is missing. Set it and start the run again:

```bash
export ANTHROPIC_API_KEY=sk-ant-...
```

Do not expect the suite to pass over these tests when no key is present. The README states that the tests will not skip, since they require a valid key to run.

**Do the tests time out?**

Look in two places. One is the key itself: confirm that it is valid and that it still has quota available. The other is the network: confirm that the machine running the tests has connectivity to api.anthropic.com.

**Are there permission denied errors?**

Here the README points to the tool configuration. Check that every MCP (Model Context Protocol) tool the test needs is included in the `allowed_tools` parameter. After that, compare the tool names with the expected format, of which `mcp__calc__add` is an example.

| Symptom | What to examine |
|---|---|
| Missing-variable error | Whether `ANTHROPIC_API_KEY` is exported |
| Timeout | Key validity, quota, access to api.anthropic.com |
| Permission denied | Contents of `allowed_tools`, format of tool names |